A 3D-printing coach app gives advice, then sits idle for roughly 45 minutes while a test piece prints. Its developer built a timer that nudges the Claude API throughout the wait so the printer manual stays stored.

For gaps that long, the 1-hour prompt cache is the better fit. Prompt caching stores a repeated prompt opening, and the timer amounts to a keep-alive: a `max_tokens: 0` request that refreshes the 5-minute cache. Anthropic measured 45-minute pauses on a 5-issue triage session, in USD:

| Model | 5-minute | 1-hour | Keep-alive |
| --- | --- | --- | --- |
| Claude Fable 5.1 | $1.68 | $0.59 | $0.71 |
| Claude Fable 5.2 | $1.43 | $0.53 | $0.65 |

The 1-hour cache was cheapest on both models. The keep-alive column also leaves out sessions that lost keep-alive requests. On either model, the developer can remove the timer and switch the cache duration to 1 hour.